`inference.headers` lists request headers that a self-hosted Claude Managed Agents server attaches to every model call. It has no default, can be set only in the YAML settings file, and maps each header name to a value. Put quotes around every fixed value, as in these example entries of the map:

```yaml
x-cost-center: "0042"
x-internal: "true"
```

Written bare, `0042` and `true` aren't read as text by YAML, and the server refuses to start on such a value.